**Q: Promptfoo accepts prompts in lots of formats. Why does the Claude cookbook's classification eval write them as Python functions?**

The reason is code reuse. Writing the prompt functions in Python lets the classification evaluation in Anthropic's claude-cookbooks repository reuse the VectorDB class, which is necessary for RAG (retrieval-augmented generation, where retrieved material is supplied to the model in the prompt). That class is defined in `vectordb.py`. Promptfoo does let you import prompts in many different formats, and prompt functions are the option this evaluation picks. The Python functions live in `prompts.py`, and they return the prompt for Promptfoo to send to the Claude API.